**Q: My understanding is that per-IP rate limiting on an authless MCP server works for Claude Desktop and Claude Code but not for individual claude.ai users. Correct?**

Correct. Claude Desktop, Claude Code and other MCP hosts connect directly from the user's machine, so they have distinct per-user IPs, and a per-IP limit works for these direct-connect clients. Requests from claude.ai behave differently: they are proxied through Anthropic's egress, so all web users share a small set of IP ranges. For claude.ai, a server can only limit the aggregate Anthropic pool. This distinction comes from the abuse-protection reference in the `build-mcp-app` skill of Anthropic's `mcp-server-dev` plugin, whose sample limiter uses a shared bucket for Anthropic's ranges and per-IP buckets for everyone else.